The `predefined_agents` list, part of the `workflows` setting in Claude Managed Agents, is where you list predefined agents that a workflow run (beta) can use. Java and PHP spell it `predefinedAgents`. C# and Go spell it `PredefinedAgents`, within `Workflows`. A predefined agent is one of two kinds of agent in a run. The other is an inline agent, which the workflow, a program written by the session's agent, defines itself.